Eduardo, a facilities planner, asks Claude to summarize everything in a building project's SharePoint folder. It holds an old `.xls` budget, a PDF contract, a `.csv` export, and the OneNote notebook with the site meeting notes. The notes never make it into the summary.

That result matches what Claude's Microsoft 365 connector can read from SharePoint and OneDrive:

- Word, Excel, and PowerPoint files, including older `.doc`, `.xls`, and `.ppt` files
- PDF
- plain-text formats such as `.txt`, `.md`, and `.csv`

Other formats, including OneNote, can't be read. Eduardo's budget, contract, and export are all supported, while the notebook isn't. For Claude to read the meeting notes through the connector, their content needs to be in a supported format, such as a Word document or a PDF.